About 65 seconds was the media socket keep-alive tolerance for Zoom Realtime Media Streams (RTMS) as of March 2026. At that date a single chosen participant's camera could be streamed at a time, using `VIDEO_SINGLE_INDIVIDUAL_STREAM` and `VIDEO_SUBSCRIPTION_REQ`, and the transcript handshake accepted `src_language` along with `enable_lid`. All three statements appeared in the March 2026 note of the RTMS quickstart in the Zoom plugin for Claude.